Listed agents in, inline agents out: a Claude Managed Agents (beta) coordinator (the agent that delegates within a session) gets that behavior from one dictionary shape written twice. The shape enables the feature, names the permitted agents under `predefined_agents` and disables `inline_agents`. In Python, with `reviewer` being a previously created agent:

```python
{"type": "enabled", "predefined_agents": [reviewer.id], "inline_agents": {"type": "disabled"}}
```

One copy becomes the `subagents` block, which covers agents spawned in threads, and another becomes the `workflows` block, which covers workflow runs. Together with `"type": "multiagent_20261001"`, the two blocks make up the coordinator's `multiagent` argument.